Devon inherited a script at a game studio that loops over staff accounts and asks, for each one, which claude.ai chats changed in the past day. He wants to know whether it is safe to leave it running untouched.

It needs rewriting. The script calls `GET /v1/compliance/apps/chats`, part of the Claude API's compliance endpoints, in this form:

```http
GET /v1/compliance/apps/chats?user_ids[]=<user_id>&updated_at.gte=2026-05-01T00:00:00Z
```

Combining `user_ids[]` with any `updated_at.*` filter (`gt`, `gte`, `lt` or `lte`) is deprecated, and after 2026-09-22 such requests are rejected with HTTP 400. To track changes, Devon omits `user_ids[]`, sets `order_by=updated_at` and paginates with `after_id`. To list particular people's chats, he keeps `user_ids[]` with `created_at.*` filters or no time filter, under the default `order_by`.